At a logistics company, the platform group already routes Amazon Bedrock traffic through a service of its own that checks who the caller is and then forwards the request. Hana, the desktop administrator, wants staff to use their normal company login and does not want AWS credentials on laptops.

Claude Desktop on 3P covers this with identity provider sign-in, configured through `inferenceIdpOidc`. It is meant for organizations that run an authenticating proxy in front of Amazon Bedrock, and it has no per-device prerequisite. Users sign in with the organization's identity provider, and the proxy calls Amazon Bedrock with its own AWS credentials. Per-user identity is handled at the proxy, so that is where Hana looks to see who made a request.